A classified-ads site has Claude screen new listings. The developer notices two things: the bill does not match Anthropic's published moderation estimate, and each flagged result includes a written reason that nothing in the app displays.

The mismatch is not surprising. Anthropic's content moderation cost estimates, such as $3,610 USD a month for 1 billion posts on Claude Haiku 5.5, are based on one particular batch processing prompt, and actual costs might differ.

The unused reason is a place to save. Removing the `explanation` field from the JSON that Claude is asked to return reduces output tokens. The requested format shrinks to this:

```
{
"violation": <Boolean field denoting whether the message should be moderated>,
"categories": [Comma-separated list of violated categories]
}
```

There is a tradeoff. The `explanation` field is a way to tell users why their post was flagged, so the developer should drop it only if that feedback isn't needed.